**`claude_code_metrics.tool_actions` in List User Activity**

`claude_code_metrics.tool_actions` breaks down how proposals from Claude Code's file modification tools were received. It is part of each row from List User Activity (`GET /v1/organizations/analytics/users`), a beta Claude API endpoint for Claude Enterprise organizations using a key with the `read:analytics` scope. The object has four entries: `edit_tool`, `multi_edit_tool`, `notebook_edit_tool` and `write_tool`. Each entry contains `accepted_count`, the number of tool proposals accepted, and `rejected_count`, the number rejected.